Looking at a dashboard of tokens per turn for a log-analysis agent, a site reliability engineer sees several modest dips and one steep cliff. He wants to know what caused each.

The agent uses two Claude API context edits, and each leaves a distinct shape. Tool-result clearing (`clear_tool_uses_20250919`) removes old tool output, and it appears as a step-down on the turn where the results were removed. In longer sessions the step can repeat as context climbs back over the trigger, the token count at which the edit fires. Compaction (`compact_20260112`) makes a larger drop each time, because its summary replaces an entire run of turns, not just the tool results inside them. The dips match clearing, and the cliff matches compaction.

The Claude Cookbook's March 20, 2026 demo enabled both edits through betas. A plot shows what a setting changed; which tool fits depends on the agent's task.